Diligence is the D in the AI Fluency Framework that ensures AI use is responsible, transparent and accountable. It is one of four competencies, together with Delegation, Description and Discernment, that give the 4D Framework its name. Claude Academy's AI Fluency for Students course presents all four as working together to create genuine AI Fluency.